**Top-level fields of the Update Slack Channel response**

Update Slack Channel, the beta Claude API endpoint for a Slack channel's Claude Tag settings, has an example 200 response with seven top-level fields: `id`, `created_at`, `updated_at`, `type`, `settings`, `sources` and `slack`. The `type` value is `"slack_channel"`. The `slack` object holds the Slack `channel_id` and `workspace_id`. This excerpt leaves out `settings` and `sources`:

```json
{
  "id": "id",
  "created_at": "2019-12-27T18:11:19.117Z",
  "slack": {
    "channel_id": "C0456EFGH",
    "workspace_id": "T0123ABCD"
  },
  "type": "slack_channel",
  "updated_at": "2019-12-27T18:11:19.117Z"
}
```